**How the beta tool runner reacts to `thread_unsupported_request`**

The beta tool runner, in Anthropic SDK releases that include the message thread helper (such as Python `anthropic` 2.2.0 or TypeScript `@anthropic-ai/sdk` 1.2.0), runs on a message thread by default wherever the platform supports threads. A message thread is a beta Messages API feature that keeps the conversation on the server briefly. The runner's thread is set to `continue_unthreaded`. When the API returns `thread_unsupported_request`, the runner sends the same turn again with no `thread` field and leaves the field off for the remaining turns.